**Old release of self-hosted Claude Managed Agents won't boot, and the cause is a different setting that still names our authorization server's host. Do I add the host back to the `mcp` lists to get it running?**

No, fix it in the other direction. During a rollback with workload authorization grants (beta), the host of each `wag` vault credential and each authorization server stays out of the old release's `mcp` lists and `CMA_MCP__ALLOWED_HOSTNAMES`. If a server can't start because another setting lists those hosts, remove them from that setting too. Where the removal leaves an entry empty, delete the entry as well.

On a release with grants, what you removed goes back only after you've set `agent_identity.wag`, replaced missing or changed credentials and, after a restore, repeated your deletions and access stops.